**An empty `path_prefixes` matches every path on a Claude Tag credential, so I figured an empty `allowed_hosts` matches every host. It returned 400. Why?**

The two lists follow different rules. `allowed_hosts`, the hosts that receive a Bundle credential, is required and must contain between 1 and 100 entries, so an empty list is out of range. `path_prefixes`, the paths that receive it, may be empty but tops out at 8 entries, each no longer than 128 bytes.

Breaking any of these limits makes the Claude Tag API (beta, Claude Enterprise only) return `400` without an error code. A lone `*` host is refused too. To cover many hosts with one entry, use a wildcard such as `*.example.com`, which matches every host under `example.com` but not `example.com` itself.